A change request at a dairy cooperative proposes rewriting two OAuth discovery documents so that Claude Enterprise can sign members in to a milk-collection MCP server through an MCP tunnel. Its impact field says "none," and the reviewer is doubtful.

The proposal is split metadata, and it has two effects to check before publishing. First, `issuer` becomes the tunnel hostname of the authorization server's route, such as `https://auth.abc123.tunnel.anthropic.com`, so each other application that validates it needs a look. Second, every client that reads the two documents receives tunnel hostnames, which accept connections only from Claude. Clients on the cooperative's own network, such as Claude Code on a member's computer, then can't sign in. If any exist, the developer drops the edits and sets **Tunnel OAuth configuration**, a connector setting that holds the URLs and leaves both documents unchanged.